**Reconnect** in Claude Code's `/mcp` view is the first fix for an MCP server that shows as connected but lists zero tools. That state means the server started successfully but isn't returning a tool list. If the count stays at zero after reconnecting, run:

```
claude --debug=mcp
```

Then read the server's stderr in the debug log at `~/.claude/debug/<session-id>.txt`.